A consultant's Claude Code setup names a model that turns out not to be found at a client's site. On older versions every request in the session failed, even though she had configured a second model as a backup.

Claude Code 2.1.152 changed how the `--fallback-model` setting handles this case. When the primary model is not found, Claude Code switches to the configured fallback model and stays on it for the rest of the session, instead of failing every request. The condition is that a fallback has been configured with `--fallback-model`.

She may notice another difference after upgrading. The same release removed the opt-in consent requirement for auto mode. When version 2.1.158 later brought auto mode to Bedrock, Vertex and Foundry for Opus 4.7 and Opus 4.8, users there opted in by setting `CLAUDE_CODE_ENABLE_AUTO_MODE=1`.